Mistakes that a prompt block stops from happening leave no trace in an eval transcript, and neither does anything the block quietly enables. Only the actions it causes are visible. Someone reading runs of a Claude-powered app may therefore see the harm a block does and none of its benefit. In eval hill-climbing, the check on this is to list the cases likely to regress, not only those likely to recover, whenever the proposed change is a removal.